# How to let Claude Code write outside its working directories

While the setting `permissions.blockWritesOutsideWorkingDirectories` is on, Claude Code refuses file writes to paths outside the session's working directories, and it does so in every permission mode. One form of the refusal reads:

```text
<path>: Writes outside the working directories are blocked (permissions.blockWritesOutsideWorkingDirectories). Add the directory with /add-dir, or remove that setting and restart Claude Code.
```

1. **Decide whether the write should happen.** If Claude shouldn't write there, do nothing.
2. **Check whether the path is a Claude Code settings file.** For a file such as `~/.claude/settings.json`, make the edit yourself. Adding its directory doesn't help, because Claude Code then refuses the write on the grounds that the target is a settings file.
3. **Add the directory.** For an existing directory that contains the path, run `/add-dir <directory>` at the Claude Code prompt, or start Claude Code with `--add-dir <directory>`.
4. **Make the access lasting, if needed.** Listing the directory under `permissions.additionalDirectories` in your user or managed settings keeps it writable in every session.
5. **Or turn the block off.** Remove `permissions.blockWritesOutsideWorkingDirectories` from every settings file that sets it, then restart Claude Code. Before v2.1.347 the refusal messages ended with `remove that setting` and left the restart unmentioned.
6. **Look elsewhere if you can't find the setting.** When none of your settings files contains it, it can come from `--settings` or from a host application. Claude Code also refuses these writes while it is unable to read `permissions` in your managed settings. Ask the person who launches or manages the session.